**Pedagogy (P) criteria**

Pedagogy, the P bucket in the rubrics of Anthropic's k12-teacher-skills repository, holds the criteria that evaluate whether an AI-generated classroom output reflects sound instructional design. They cover standards alignment, prerequisite and forward connections, appropriate instructional model, discourse structures, attention to student struggle, and visual/representational choices. The repository's evals README describes them as "the criteria most directly grounded in curriculum research and learning science."